Marisol, a data engineer, wants to tell Anthropic that Claude Code kept misreading a YAML pipeline file. She types `/feedback` at the prompt, expects a dialog, and gets a line of text instead:

```text
/feedback is disabled by your organization's policy.
```

In Claude Code, this message means product feedback is turned off, so the command she typed doesn't open the feedback dialog. Despite the wording, it has two possible causes. One is that her organization's policy doesn't allow product feedback from Claude Code. The other is that the feedback service refused a report she sent earlier, which can produce the message for seven days on that machine (Claude Code v2.1.319 and later). Either way, Marisol can report the bug at https://github.com/anthropics/claude-code/issues. Those issues are public, so she leaves out anything confidential.